`compact_before_next_turn()` is the Python method on the Claude SDK tool runner that requests on-demand compaction, a beta feature in which Claude summarizes the conversation into a single `compaction` block. After you call it, the runner waits until the current turn and its tool calls complete, sends the compaction request, and replaces its history with the message that comes back. The method is spelled `compactBeforeNextTurn()` in TypeScript, Java and PHP, `CompactBeforeNextTurn()` in C# and Go, and `compact_before_next_turn` in Ruby. The runner doesn't add the `compact-2026-09-04` beta, so include it when you create the runner.